**Does the shell remember anything between commands?**

*I've assumed each shell command from Claude starts from scratch, and that file edits need some custom tool. Still accurate?*

Both assumptions need updating. The Claude API's bash tool runs shell commands in a persistent session that maintains state, not a fresh one per command. For edits, the text editor tool views and modifies text files so Claude can debug, fix, and improve code. You write no schema for `bash` or `text_editor`, since Anthropic publishes both and trains Claude on them. They remain client tools, however. When Claude returns a `tool_use` block, your application performs the command or edit and replies with a `tool_result`.